**I noticed a "Verified" label on the Canva Design Skills - Automations.app plugin. Am I right that this means Anthropic confirmed who the developer is?**

That's right. The Claude marketplace lists Canva Design Skills - Automations.app under the Verified developer tier, and it explains the tier this way: "Verified plugins come from developers whose identity Anthropic has verified." The developer in this case is Automations.app, which the listing names as the maker of the plugin. As worded, the label is a statement about the identity of the developer. The plugin itself provides twelve independent Canva design workflows covering briefs, brand kits, social assets, ads, presentations, templates, accessibility and export.